**A dashboard that has to guess what a tool sends back**

Priya maintains a warning board for a regional bus company. A colleague is writing a weather server for the Model Context Protocol (MCP), and she keeps asking him in chat which fields each answer will contain and what they mean.

The Python MCP SDK (2.4.0 or higher, on Python 3.11 or higher) lets the server publish that answer as an output schema, which tells clients what shape of data to expect from a tool. The colleague declares Pydantic `BaseModel` classes, and the SDK turns them into schemas. In the MCP weather server tutorial, `Alerts` and `Forecast` become the output schemas of `get_alerts` and `get_forecast`. Each `description` explains its field to whoever reads the schema.

```python
from pydantic import BaseModel, Field

class Alert(BaseModel):
    """One active weather alert."""

    event: str = Field(description="The kind of weather event")
    area: str = Field(description="The area the alert covers")
    severity: str = Field(description="How severe the event is")
    description: str = Field(description="What is happening")
    instructions: str = Field(description="What people in the area should do")


class Alerts(BaseModel):
    """Active weather alerts for a US state."""

    alerts: list[Alert] = Field(description="Active alerts, empty if there are none")
```